Remaining room in the context window matters when a link leads to an unusual file type. If Claude's web fetch tool gets back something like a ZIP archive, meaning anything outside text, HTML and PDF, the Claude API estimates whether it fits. The check is waived for fetches issued through dynamic filtering, the code-based filtering offered from `web_fetch_20260209` with Claude 4.6 and later models and Claude Mythos Preview. Otherwise, an estimate that it won't fit can produce a `content_too_large` error.